**Q: I run a small shop and honestly I've lost track of which customers haven't paid. Can the Invoices & Payments for GoHighLevel plugin just tell me who owes me?**

It can, through a skill called `check-unpaid-invoices`. This skill, part of MakeBox's Invoices & Payments for GoHighLevel plugin in the Claude plugin marketplace, shows who owes money in GoHighLevel. It lists unpaid and overdue invoices by customer and by how late they are, and it gives totals. The skill's description says to use it when someone asks things like who owes me, who has not paid, or which invoices are overdue, so your question is the kind it is meant for.